For a day-by-day view of Claude API costs in US dollars, an organization can send `GET /v1/organizations/cost_report`. The response is a report whose USD costs are grouped into daily buckets. The Claude API beta reference names this operation Get Cost Report and places a [Legacy] tag on its description.